**Decision guide: which privacy obligation does the situation trigger?**

This guide follows the privacy overview in the `compliance-check` skill of Anthropic's Legal Productivity Plugin (GitHub repository anthropics/knowledge-work-plugins). It covers the General Data Protection Regulation (GDPR) and the California Consumer Privacy Act / California Privacy Rights Act (CCPA/CPRA). The skill does not provide legal advice and says to verify current requirements with authoritative sources.

**Is the processing likely to result in high risk to individuals?** If so, the skill says that the GDPR requires a data protection impact assessment (DPIA).

**Is the organization a public authority, or does it carry out large-scale processing of special categories or large-scale systematic monitoring?** Those are the cases in which the skill says a Data Protection Officer must be appointed under the GDPR.

**Has a personal data breach come to light?** The GDPR allows 72 hours from becoming aware of it to notify the supervisory authority. Where the risk is high, affected individuals must also be told without undue delay.

**Is personal information about to be collected under CCPA/CPRA?** A privacy notice describing the categories collected and the purposes is due at or before collection.

**Is a service provider involved under CCPA/CPRA?** The contract must restrict its use of personal information to the specified business purpose.

**Is this routine GDPR work for an in-house legal team?** The skill lists five common touchpoints:
- Reviewing vendor DPAs (Data Processing Agreements or Addenda) for GDPR compliance
- Advising product teams on privacy by design requirements
- Responding to supervisory authority inquiries
- Managing cross-border data transfer mechanisms
- Reviewing consent mechanisms and privacy notices